**Bundle Domains in Claude Tag: overrides and default methods**

A Bundle Domain in Claude Tag allows or blocks requests in the sessions that can use a Bundle, which is attached to a Slack channel or a Slack workspace. A block is not final, because a Bundle attached closer to the channel can override it. Allowing a named host covers only `GET`, `HEAD` and `OPTIONS` by default, and it stops other methods that only the environment allowed.